Reading a Claude Console organization's IP allowlist from a program is possible through the Admin API, the API for managing an organization. The endpoints that return the allowlist have beta status. A credential that can perform this read is the Console Admin API key, whose secret starts with `sk-ant-admin01-`.